**The selected organization can't approve the app**

During linking in the Claude Platform OAuth linked billing beta, a person may pick a Claude organization that is unable to approve the app. No connection to the app's user profile results, and the remedy is for the person to choose a different organization. An app recognizes this case by reading `error_description` on the `access_denied` error, where the wording is `the request cannot be approved for this organization`.